During a pilot at an insurance brokerage, handing tasks to Claude works for testers at home but fails for several in the branch office, and for one person on an aging laptop. The help desk technician is about to start combing through account permissions.

With Claude Cowork, the product in which Claude executes multi-step tasks for users, the machines and the network are the likelier cause. Endpoint and network issues are the most common source of Cowork deployment problems. On Enterprise plans, Cowork used as a separate option runs locally by default, so its infrastructure requirements differ from those of claude.ai. Admins should ensure three things:

1. Required domains are allowlisted.
2. Minimum OS versions are met.
3. Any proxy or firewall rules permit Claude Cowork traffic.

These checks belong in planning, before deployment to the wider organization.